`claude_code_runner_pool_proxy_key_minted` is a Compliance API activity type, listed by `GET /v1/compliance/activities`. It records that an administrator minted an agent proxy key for a self-hosted Claude Code runner pool. An agent proxy key is a key that a customer-run agent proxy trades for short-lived proxy tokens, and it cannot register runners. The activity never records the key itself.